`add`, `list` and `delete` on `client.beta().sessions().resources()` do not all begin with the same kind of ID. In these beta Managed Agents methods of the Anthropic Java SDK, `add(session.id(), ...)` and `list(session.id())` start with the session ID. `delete` starts with the ID of the resource, meaning the attached item, and receives the session ID inside `ResourceDeleteParams`.

```java
var listed = client.beta().sessions().resources().list(session.id());

client.beta().sessions().resources().delete(resource.id(), ResourceDeleteParams.builder()
    .sessionId(session.id())
    .build());
```